An engineer at a freight company knows her chat panel's library must be pasted into the HTML, but she has not worked out the server code that does it.

The scaffold in the `build-mcp-app` skill (`mcp-server-dev` plugin) shows it for MCP app widgets, pages rendered in a chat host's iframe. It calls bundling mandatory because the iframe's CSP blocks CDN script fetches. The server reads the ext-apps browser bundle with `readFileSync`, rewrites its trailing `export{...}` statement into a `globalThis.ExtApps={...}` object, and substitutes the result for the placeholder in the HTML.

```typescript
import { readFileSync } from "node:fs";
import { createRequire } from "node:module";
const require = createRequire(import.meta.url);

const bundle = readFileSync(
  require.resolve("@modelcontextprotocol/ext-apps/app-with-deps"), "utf8",
).replace(/export\{([^}]+)\};?\s*$/, (_, body) =>
  "globalThis.ExtApps={" +
  body.split(",").map((p) => {
    const [local, exported] = p.split(" as ").map((s) => s.trim());
    return `${exported ?? local}:${local}`;
  }).join(",") + "};",
);
const pickerHtml = readFileSync("./widgets/picker.html", "utf8")
  .replace("/*__EXT_APPS_BUNDLE__*/", () => bundle);
```